**Q: I've got a folder with far more than a few dozen notes. Will the clinical-note-extract workflow handle that in one call?**

Not through the workflow path. In the clinical-note-extract skill from anthropics/healthcare, note text is passed inline in the workflow's `args`, so a single call tops out at a few dozen notes. For larger corpora the skill switches to a script:

```
bun <this skill dir>/scripts/batch.ts <notes-dir> <schema.json> records.jsonl
```

The script reads the files in trusted code and spawns one extraction per note, with tools disabled and the same rules the workflow uses. Its output goes to `records.jsonl`, and the skill then resumes at the validation step, running over that file.